**Worked example: unpacking a 60% headline**

A team evaluates a summarization app built on the Claude API. The run makes 200 attempts, records 120 passes, and reports 60%. The runner wrote a 0 for everything else, so the team opens the 80 zeros. The counts here are illustrative.

| Cause | Attempts |
|---|---|
| Timeout | 12 |
| Rate-limit error after retries | 8 |
| Cut off at `max_tokens` | 10 |
| Refusal | 15 |
| Incorrect summary | 35 |

Timeouts, errors after retries and clipped responses were silently mixed in with real answers, so the 60% figure is contaminated. The same would hold for unparseable output, a tool that threw, or a failed grader, and it would hold if those events had been scored as passes.

The 20 timeouts and rate-limit errors produced nothing scorable. They move out of `results.jsonl` and into the `errors.jsonl` sidecar, each tagged with a failure class. The classes are harness/serving error, timeout and served-model mismatch. Left in the results file, they would hold their `(case, rep)` slots, meaning the entry for one repetition of one case, and would block resume.

The 10 clipped responses stay visible as `status: truncated` and are no longer treated as wrong. Reading them, the team had assumed the model chose to stop early, which is an easy misreading. The check that would have caught it compares the longest prompt and the longest plausible correct answer against the configured context window and `max_tokens`.

The 15 refusals remain graded outcomes and are reported as a separate metric, never added to the 35 capability failures.

The corrected report lists 120 passes, 35 wrong answers, 15 refusals, 10 truncated rows and 20 errored attempts.